Narrowing TRES Finance financial issues to one type is meant to happen at presentation time, after all issues have been fetched. The reason is that the query's `type` filter works on internal database values, and these may differ from the display names. Severity can be filtered in the request, provided the value is lowercase to match what the database stores: `"high"`, `"medium"` or `"low"`. These rules for the `financialIssue` GraphQL query are given to Claude by the tres-cost-basis skill of the TRES Finance plugin for Claude Code.